# The Three Zoom OAuth Token Types

The partner-built Zoom plugin in Anthropic's knowledge-work-plugins GitHub repository is a Claude plugin for planning, building and debugging Zoom integrations. Its oauth skill includes a reference titled "Token Lifecycle", which explains how Zoom OAuth tokens are created, expire, refresh and revoke. The reference distinguishes three token types, each with its own purpose and lifetime.

**The access token** is the credential that authenticates API requests. According to the skill, it lasts 1 hour in all OAuth flows, and it travels in this request header:

```
Authorization: Bearer {access_token}
```

Its format is an opaque string, not a JWT.

**The refresh token** lets an integration obtain new access tokens without asking the user to authorize again. The skill gives no single lifetime for it, because the lifetime varies by flow, account and app configuration. About 90 days is common for some user-based flows, and the skill advises treating that figure as changeable behavior.

**The authorization code** is a temporary code that the app exchanges for an access token. It lasts 5 minutes and is used only in two flows, User OAuth and Device Flow. The code works once: after the exchange it becomes invalid.

Ordered by lifetime, the three types run from 5 minutes for the authorization code, to 1 hour for the access token, to a variable period for the refresh token. Of these figures, the 1-hour access token lifetime is the one that the skill applies to every flow, while the refresh token's roughly 90 days is the one that it flags as subject to change.